The 4-series Claude models supported for permission policies in Claude Managed Agents (beta) number six. Permission policies are the settings that control which agent, MCP, and custom tool calls can run. Four of the six are Opus models: `claude-opus-4-8`, `claude-opus-4-7`, `claude-opus-4-6`, and `claude-opus-4-5-20251101`. The other two are `claude-sonnet-4-6` and `claude-haiku-4-5-20251001`. Newer Opus, Sonnet, and Haiku models, along with Fable and Mythos models, are supported as well.